When a Claude Enterprise custom role should treat a connector's tools differently, for example allowing one and blocking another, set that connector to Custom and choose a level for every tool on its own. The available levels are Always allow, Always ask, and Blocked, and they can also be applied more broadly to one whole connector or to all connectors. These choices are made in the role editor, on its Connectors tab.